Piping text into `claude` without `-p` on macOS or Linux opens a normal interactive Claude Code session, with the piped text submitted as the opening prompt. Although stdin isn't a terminal in that case, keystrokes still arrive because Claude Code takes them from `/dev/tty`. If opening that device fails, the user sees `Claude Code can't read the keyboard here`, in a variant whose first line mentions `/dev/tty` and differs from the Windows text.